**People keep saying "hillclimb the agent." What does that mean in practice?**

In Anthropic's forward deployed engineering (FDE) playbook, hillclimbing is the iterative process of refining agent instructions to improve task performance on a benchmark until the agent meets its acceptance criteria. A typical iteration has four steps:

1. Run the full set of eval cases, ideally with several trials each.
2. Read the traces, meaning the output plus the tool calls, reasoning and intermediate results.
3. Cluster the failures into failure modes.
4. Patch the primitives, which are the system prompt, tools or skills.

After patching, the team reruns the full set to confirm that the failure mode improved and that nothing else regressed.